`fallbacks: "default"` ties the retry model to the category of the refusal.

```text
fallbacks: "default"
```

With this setting, server-side fallback (in beta on supporting platforms) looks at the category of a Claude Opus 5.6 refusal to determine the model, and some categories have no model assigned. A developer can also write the retry in their own code. Fallback credit, also in beta, is for that case and applies to Claude Opus 5.5, Claude Opus 5, and Claude Opus 4.8.